**Fresh checkout, no packages installed, tests won't start. How should my Claude Sonnet 5.5 agent get the dependencies? `sudo` and the system package manager?**

No. The verification paragraph recommended for Claude Sonnet 5.5 coding system prompts, which makes the model run a real check before reporting a change as done, rules out both. When the project's declared dependencies are all that's missing, the model installs them with the project's own package manager and lockfile. It skips the install if you have told it not to install them. The clause reads:

```text
if all that is missing is the project's declared dependencies, install them with its own package manager and lockfile (for example, npm install or pip install -r requirements.txt), never through sudo or the system package manager, unless told not to.
```